**Lecture notes: provenance in Compliance API chat data**

Provenance here means knowing where an ID was found. It governs how a client of the Compliance API (Claude Enterprise organizations, `read:compliance_user_data` scope) moves from a chat's messages to the files themselves.

**Messages hold descriptions.** A file entry from Get chat messages says what a file is. Take this `generated_files` entry:

```json
{
  "id": "claude_file_01Qm7RzKdTgWnYbVx3HcLpE5",
  "filename": "requirements_tracker.xlsx",
  "mime_type": "application/vnd.openxmlformats-officedocument.spreadsheetml.sheet",
  "size_bytes": 18432,
  "md5": "5ccf4e7dd3bdfa729883d6764631ac60"
}
```

The `files` entry in Anthropic's example response has the same five fields and adds `created_at`. Getting the spreadsheet takes a second request.

**The listing array selects the endpoint.** Pass an entry's `id` to the content endpoint for its array, whether `files`, `generated_files` or `artifacts`. Artifacts, which are versioned documents, are requested by `version_id`.

**The prefix does not select it.** The ID above starts with `claude_file_`, as an uploaded PDF's does, yet it was listed in `generated_files` beside a `claude_gen_file_...` entry. For downloads and metadata requests, handle IDs as opaque strings. Prefixes count only when deleting files that Claude gave a user.

**Authorship does not select it either.** Claude's output reaches two arrays. PDFs, spreadsheets or slide decks that the assistant created through tool use during the conversation are in `generated_files`. Files that Claude gave the user from a session in the cloud can be in the assistant message's `files`, and those use the content endpoint for `files`.

**One case has no chat provenance.** An artifact that Claude creates in a chat can be a code artifact, with an ID beginning `cart_`. No message lists it under `artifacts`. List code artifacts returns it, without identifying the originating chat.